**`cache_control`: what is stripped and what is kept**

`cache_control` can appear on earlier turns, on the newest messages, on `system`, on `tools`, and at the top level of a request. The SDK thread helper for message threads (beta, header `message-threads-2026-08-12`) removes it from only the first of these, and only when it sends those earlier turns again. Examples are a replay, which resends the full conversation in a new create request, and the first turn of a fork. The newest messages, `system`, `tools`, and the top-level `cache_control` are transmitted exactly as supplied.